Kwame is setting up an on-call runbook at a software company with a Claude Enterprise organization. If a bad Plugin release reaches members overnight, the engineer on duty should be able to switch back to an older version, and Kwame has to decide which credential to put in the runbook's secret store.

The rollback uses the Update Plugin endpoint of the Plugins API, `POST /v1/organizations/plugins/{plugin_id}`. The credential it accepts is an Admin API key with the `write:plugins` scope, so Kwame needs both the right kind of key and that scope on it. The key is sent as a bearer token:

```bash
-H "Authorization: Bearer $ANTHROPIC_API_KEY"
```

His runbook should also warn that each call pins the served version, which cannot currently be undone.